**Q: I'm new to the analytics API and searched the response for something like "claude_in_office" with no luck. Where is Claude in Office usage?**

Look for the `office_agent_` prefix. In Get Activity Summaries (`GET /v1/organizations/analytics/summaries`), Claude in Office activity appears as `office_agent_daily_active_user_count` for the requested day, `office_agent_weekly_active_user_count` for the 7-day rolling window, and `office_agent_monthly_active_user_count` for the 30-day rolling window. Each value is the number of users with Claude in Office activity in that period. If none of the three keys shows up, the per-product breakdown is not enabled for your organization, since they are omitted until it is. The endpoint requires a Claude Enterprise plan and an API key with the `read:analytics` scope.